**Q: How should a Rust MCP client shut down its server connection, especially if something fails halfway?**

The Rust version of the Model Context Protocol (MCP) "Build an MCP client" tutorial gives three resource-management rules. Always cancel the MCP session during cleanup. Make sure cleanup runs even when connecting or the chat loop fails. Avoid starting a second server while a session is active.

Its `cleanup` method stops the session and the child process:

```rust
async fn cleanup(&mut self) -> Result<()> {
    if let Some(session) = self.session.take() {
        let _ = session.cancel().await;
    }
    Ok(())
}
```

In `main`, the outcome of connecting and chatting is stored in `result`, and errors are propagated only after cleanup has run:

```rust
let cleanup_result = client.cleanup().await;

result?;
cleanup_result?;
```